**Q: I'm new to this plugin. What does the little † beside a holding in my drift analysis mean?**

It marks a fund-health flag from the connected analytics platform. The portfolio-rebalance-review skill in Anthropic's Claude for Financial Advisors plugin places fund health with the holdings it describes, in the drift analysis's Current Allocation section. That placement applies whichever read returned the flag, whether the Step 2b analytics or a further read offered in Step 6. The mark is explained by one line under that section, with the platform's name filled in:

*† flagged by [platform]; not a recommendation*